`spectrophotometry/REC/2024/06/spectrophotometry.schema.json` is the Allotrope Simple Model (ASM) schema for spectrophotometry (UV-Vis). The schema overview of the instrument-data-to-allotrope skill, in Anthropic's bio-research plugin, gives it five key fields: `absorbance`, which is dimensionless; `wavelength`, in nm; `transmittance`, as a percentage; `pathlength`, in cm; and `concentration`, which is stated with units.